When a book goes to print, the publisher's editors archive its claude.ai project. For the year-end review, a developer wants to see which cost code each finished title carries, and his script currently filters archived projects out on the guess that they can't be reached.

The filter can go. With the Admin API project tag endpoints, in beta for eligible Claude Enterprise organizations, an archived project's tags (labels such as `cost_code` set to `CC-4410`) are read and set exactly as on any other project. The Python SDK call is the usual one:

```python
client = anthropic.Anthropic()

project_tags = client.beta.organization.apps.projects.tags.retrieve(
    "claude_proj_01KGp4eZNug9ri4kE35RSppq"
)

for key, value in project_tags.tags.items():
    print(f"{key}: {value}")
```

An untagged project returns `tags` as `{}`. He can add a missing tag with `tags.update`, but a tag counts in reports only from the time it is set, so earlier usage isn't relabeled.